**We prototyped an agent with the memory tool on the Claude API, and production is going to be Microsoft Foundry. Does the tool survive the move, and do we lose any models?**

The tool is supported there, and the memory tool's listing excludes no models. Microsoft Foundry offers the Claude memory tool through the Messages API with the status Available for all models, which matches its entry for the first-party Claude API.

The division of work is also a property of the tool itself. The memory tool is client-side: Claude asks to create, read, update or delete files under `/memories`, and your application carries out each request and answers with a `tool_result` block. Where and how the memory files are stored remains your decision on Microsoft Foundry.